**Decision guide: Claude Opus, Claude Fable 5.2 or Claude Mythos 5.2 on the Claude API**

*Question 1: Have you evaluated the latest Claude Opus model?* If you haven't, begin there, because it is the recommended starting point for most workloads. If the results fall short, raise the effort and rerun your evals before you change models.

*Question 2: Does a Claude Opus model at higher effort still miss your requirements?* That result is the signal to move to Claude Fable 5.2, which is built for demanding reasoning and long-horizon agentic work. Its Claude API ID is `claude-fable-5-2`, and every customer on the Claude API can use it.

*Question 3: Does Claude Mythos 5.2 offer more?* It doesn't add capability. Claude Mythos 5.2 (`claude-mythos-5-2`) has the same capabilities as Claude Fable 5.2 and differs in who can get it. Access goes to organizations verified through Anthropic's verification programs, of which the Cyber Verification Program is one. An organization without that verification uses Claude Fable 5.2.

*Question 4: Does the workload fit the limits?* Both models share these specifications:

| Property | Claude Fable 5.2 and Claude Mythos 5.2 |
| --- | --- |
| Context window | 1M tokens, as both the default and the maximum |
| Max output | 128k tokens |
| Tokenizer | The one introduced with Claude Opus 4.7 |
| Thinking | Adaptive thinking, always on |

*Question 5: Does your design depend on turning thinking off?* Neither Claude Fable 5.2 nor Claude Mythos 5.2 runs without adaptive thinking. The available control is the effort parameter, which sets how deeply the model thinks.